**Worked example: tracing a late-night incident through a Claude Tag channel**

Louis Claxton's "The AI-native SDLC playbook" (August 21, 2026) describes incidents that arrive through workplace chat, such as a 10pm Slack message asking for an urgent fix. Claude Tag, available in Slack when the playbook was published, makes Claude a member of such a channel under its own identity, so every new incident has a first responder. The playbook's claim about record keeping is that "The channel is the audit trail." Four things stay where the incident was handled, and the 10pm case shows each of them.

1. **Request.** The urgent message is posted in the incident channel and remains there.
2. **Diagnosis.** Any team member can test hypotheses, explore options and investigate in real time, and the channel history adds to the auditability of that work.
3. **Human authorization.** A person's approval is part of the same channel record as the request and the diagnosis.
4. **Fix.** The fix stays with the rest of the record. Using MCP access, Claude verifies that the affected metric has returned to baseline and confirms this in the thread.

Claude also writes the post-mortem to a version-controlled lessons file that later investigations can read.

The third item matches the position that the playbook takes in its closing thoughts. It argues there that models and harnesses have advanced enough for organizations to change the whole software development lifecycle (SDLC), the process that takes software from idea to production, and not only the writing of code. According to the playbook, that change leaves human judgement central and takes account of the governance and regulation requirements of large enterprise organizations. Its two-sentence summary reads: "The loop keeps running. Human judgement stays above it."